Telling which self-set spend limit blocked a Claude API request comes down to one word in the HTTP 400 message. If the word "workspace" appears in the opening, a workspace limit was reached, and the text starts `You have reached your specified workspace API usage limits`. Without that word, the opening reads `You have reached your specified API usage limits`. The error type is `invalid_request_error` for either message.